# Decision guide: single file, ZIP archive, or the content endpoint

Anthropic's Compliance API downloads a Code Artifact version with `GET /v1/compliance/apps/code/artifacts/{artifact_id}/versions/{version_id}`. The right request depends on the Artifact's type and on how many files the version has.

**An ordinary version with several files.** Add `multi_file_format=zip` to receive a ZIP archive of the files. When a version cannot be returned as a single file, for example because it has more than one, the API answers `422` with `error.details.error_code` set to `multi_file_unavailable`. Add the parameter when that error's message says to.

**A Claude Doc or a Claude Sheet.** These are Artifacts whose `artifact_type` is `claude_docs` or `claude_sheets`, and the ZIP option does not apply to their versions. A version of either with more than one file returns `422` `multi_file_unavailable` whether or not `multi_file_format=zip` is set, because the version holds only the web page that displays the Doc or the Sheet. The Doc's text or the Sheet's data comes from a different endpoint:

```
GET /v1/compliance/apps/code/artifacts/{artifact_id}/content?multi_file_format=zip
```

**Telling which form the version download returned.** A request with `multi_file_format=zip` can still yield a single file, so read the headers.

| Header | ZIP archive | Single file |
|---|---|---|
| `Content-Type` | `application/zip` | the stored MIME type |
| Name in `Content-Disposition` | `{artifact_id}-{version_id}.zip` | `{artifact_id}-{version_id}.txt` |

The name is delivered as `attachment; filename*=utf-8''<name>` (RFC 5987). Check whether it ends in `.zip`. A `.txt` ending says nothing about the kind of content, since every non-archive download gets it. Both forms carry `Cache-Control: no-store, private`.